In Anthropic's `procedure-coding` skill (anthropics/healthcare repository), three categories cover tests, studies and medicine services. Laboratory and pathology means each ordered test that has a result in the note, and panels such as CBC, BMP and CMP bill as the panel code, not as their components. Imaging is listed study by study, by modality and body part, with the documented view or contrast detail. Medicine services include vaccinations administered, infusions, therapeutic injections, ECGs, pulmonary function and physical therapy.